**`sampling_callback` in a Python MCP client**

The sampling callback is the function in a Python Model Context Protocol (MCP) client that handles sampling requests, which are a server's requests for the client to call Claude. It is an async function taking `context: RequestContext` and `params: CreateMessageRequestParams`. The callback calls Claude with `params.messages` using the Anthropic SDK, a step that `chat` performs in this example, and returns a `CreateMessageResult`:

```python
async def sampling_callback(
    context: RequestContext, params: CreateMessageRequestParams
):
    # Call Claude using the Anthropic SDK
    text = await chat(params.messages)

    return CreateMessageResult(
        role="assistant",
        model=model,
        content=TextContent(type="text", text=text),
    )
```